Deciding who gets an Enterprise Admin API key for Claude Tag is partly a decision about Claude's reach on the network. In the beta Claude Tag API, open only to Claude Enterprise organizations, one kind of key can allow hosts in a Bundle and remove block entries that a colleague created, as long as those blocks aren't read-only. Reading entries for an audit needs just `read:claude_tag`. The key to keep in few hands is the one with `write:claude_tag`.